A wedding planner's vendor agent has been sending booking requests with little oversight, and after a double-booked florist the planner wants to approve each call. The agent already exists, so the developer needs an order of work.

For Claude Managed Agents on Amazon Bedrock (beta), the change opens with two steps built on the permission policy that makes calls wait for a person:

```json
{"type": "always_ask"}
```

First, read the agent and update it with this policy on the toolset and on each per-tool `configs` (C#, Go: `Configs`) entry that shows another policy. Second, read the agent back, and update any entry that still shows something else.

Each update replaces the agent's `tools` (C#, Go: `Tools`), so both must resend everything worth keeping. Leaving out an entry that disables a tool can enable it. Coordinators that list the agent, session-starting code and existing sessions are handled afterward.